**I've run sales ops for years, and my worry with Claude Cowork is losing control. In Anthropic's sales webinar, do messages go out without anyone checking them, and does Cowork replace Salesforce as our record?**

Neither is how the webinar presents it. In "How Anthropic's sales team run their week with Cowork," Anthropic describes staying in control of Claude Cowork sales workflows through plain-language prompts and human approval on every send, so a person signs off each time something goes out. Salesforce and your data warehouse are still the system of record, meaning the authoritative home for the data. The Friday forecast in the webinar, for example, is pulled from Salesforce and BigQuery.